**Where managed MCP configuration controls claude.ai connectors**

When Claude Code itself pulls a claude.ai connector (an MCP server from claude.ai) into a session, the managed MCP configuration and Claude Code's connector settings decide what happens to that connector. This direct fetch from claude.ai is how connectors arrive when Claude Code runs in a terminal, in VS Code, in JetBrains, or through the Agent SDK. It does not describe cloud sessions, where the cloud host supplies connectors, or the desktop app's local and SSH sessions, where the app delivers them.